**Generic tag names such as `<text_1>` and `<text_2>`**

`<text_1>` and `<text_2>` are examples of generic names for XML tags, the angle-bracket labels in a Claude Platform prompt. They show Claude where each part starts and ends but not what each part is. If a shop's app puts its old returns policy in `<text_1>` and the new one in `<text_2>`, Claude still has to guess and might open with "I'm assuming Text 2 is the new policy." That guess is correct, but the next one might be wrong.